**"Yes" for Legacy ZDR with a Covered Model**

"Yes" in the Claude API feature eligibility tables normally means a feature is fully eligible under the arrangement. For legacy zero data retention (Legacy ZDR), the model matters too. Covered Models require 30-day retention unless an organization qualifies to use them with zero data retention; they include Claude Opus 5.6, Claude Fable 5.2 and Claude Mythos 5.2. When a request uses one of them, the "Yes" holds only if the organization qualifies to use that particular model under Legacy ZDR.